**I get how the investors benefit, but has building on Claude done anything for BlueFlame AI's own business?**

According to COO Henry Lindemann, it has. Speaking in Anthropic's case study about the Claude-powered analysis that BlueFlame AI offers lean investment teams, he said, "We're able to do something unique in the market." Lindemann credited the capability with two effects: "It's driving client acquisition and retention, while proving that generative AI really works for investment firms." The case study calls the capability transformative for both the clients and BlueFlame's business.